Sign-in worked on Anton's test machine, but the app looks no different to him. He administers Claude for a regional planning commission and wants visible proof that the commission's own settings are arriving in the app before he reports that the pilot succeeded.

In Claude for Government, the Claude Desktop banner makes a simple test. On the Config page of the web portal, under Appearance, Anton turns on the Claude Desktop banner, enters a short text such as "Pilot test", and saves. The banner should appear in Claude Desktop after sign-in.

The test works because an agency's settings arrive at sign-in, once the bootstrap address has pointed the app at Claude for Government. A banner showing Anton's text came from his Config page. If a tenant administrator has locked the banner with Must use this value, it cannot be changed in an organization's Config.